The `/pre-meeting` skill in Anthropic's Claude for Financial Advisors plugin ranks where meeting notes come from. First are the AI results and summaries of the meeting-intelligence tool, for example Zocks. The raw transcript is used only when the client's own words are needed verbatim, as for a direct quote. If the tool isn't connected, or is connected but returns no contact or meetings for the household (the more common case), Claude is told to use what the CRM logged from prior meetings. A manual paste or upload comes last, only if neither is available.